**We bring our own CA to a Claude Enterprise MCP tunnel, with one cluster on Helm and one on Argo CD. How do I make setup run again on each?**

On Helm, when neither the first install nor an upgrade failed, leave the release installed and apply the change, adding this flag after `-f values.yaml`:

```bash
--set setup.force=true
```

On Argo CD, set `setup.skip: false` and start a full sync. After a failed sync, start it as the fix for an Argo CD sync that fails at setup describes. With your own certificate authority (CA), set `setup.skip` back to `true` afterward.

Keep the `mcp-tunnel` Secret in both clusters, since it can hold a CA already on the tunnel. Research preview tunnels need release 3.0.0 or later.